The Usage page in Claude Console, at platform.claude.com/spending/api-usage, supports an audit of API usage. Clicking **Export** downloads a CSV that breaks usage down by API key and model. Reviewing the file reveals where an application still calls deprecated Claude models, those that work but are no longer recommended, so updates to newer models can be prioritized before the retirement date.